**Where most Zoom OAuth bugs come from**

*Our Zoom integration breaks in odd ways after running fine for a while. Where would you look first?*

Start with how tokens live and die. The Zoom plugin's zoom-oauth skill, in the anthropics/knowledge-work-plugins repository, claims that 99% of Zoom OAuth issues stem from misunderstanding the token lifecycle. It names three parts. Expiration comes first: tokens last 1 hour in all flows. Refresh token rotation is second, and it means your app must save the new refresh token it receives. Revocation is third: revoking invalidates all tokens. The 99% figure is the skill's own claim, but those three behaviors make a useful checklist for an integration that works at first and fails later.